For a lab meeting slide, an immunologist wants a two-dimensional map that shows whether her newly annotated cells land beside the matching atlas cells. She has already merged atlas and new cells into one object, `adata_combined`, with the scANVI latent representation stored as `X_scANVI`.

The label transfer guide in the scvi-tools skill of Anthropic's bio-research plugin gives the steps for a joint UMAP of reference and query data. Neighbors are computed on the scANVI embedding, the UMAP is built from them, and the plot is colored three ways:

```python
sc.pp.neighbors(adata_combined, use_rep="X_scANVI")
sc.tl.umap(adata_combined)

sc.pl.umap(
    adata_combined,
    color=["dataset", "cell_type", "predicted_cell_type"],
    ncols=2
)
```

The `dataset` column marks cells as reference or query, `cell_type` holds the reference annotations, and `predicted_cell_type` holds the transferred labels. With `ncols=2` the panels are laid out in two columns.